**Allowing a domain and one exact host for Desktop SSH**

To let Claude Desktop SSH sessions reach `devboxes.example.com`, everything beneath it, and the single machine `bastion.example.com`, two managed patterns are enough:

```json
{
  "sshHostAllowlist": ["*.devboxes.example.com", "bastion.example.com"]
}
```

A leading `*.` covers the bare domain as well as its subdomains, while a lone `*` would admit every host. Other entries must equal the hostname that results once `~/.ssh/config` has been resolved, and letter case is ignored throughout. These are the matching rules of `sshHostAllowlist`.